Anthropic's webinar "Opus 5.5 for Work" includes a walk-through of a real project done with Claude Opus 5.5. The project moves through three stages in order. It begins with data analysis, continues to writing a doc with a teammate, and ends with presenting the work in slide format. The webinar is available on demand, and Anthropic lists this project among the things viewers will learn, alongside the improvements of Opus 5.5 over Opus 5.0.